A reviewable table of scored design options is the last output of a fixed sequence, and just before it comes a memo giving the recommendation, reasoning, ruled-out options and risks. Earlier steps are a separate constraint check, a sensitivity analysis, and the calculation of weighted totals with a ranking. The first step is loading and checking the matrix of criteria, weights, options and scores. This order is the quick start of trade-study-report, a skill in the Claude for Manufacturing plugin.